On Claude Platform, OpenTelemetry traces Messages API requests and Managed Agents sessions while your application code stays as it is. The Claude API can produce a span for every model request and for every tool use that it runs. Spans start flowing to your observability platform when you add a *destination*, meaning the platform's OTLP endpoint together with the way to authenticate to it. After delivery, that service holds the data outside Anthropic, and its own retention and access controls apply.